# How to Template, Install and Share a Zoom Team Chat App

These steps follow the team-chat environment setup guide in the Zoom plugin for Claude, found under `partner-built/zoom-plugin` in the `anthropics/knowledge-work-plugins` repository. They assume the Zoom app already exists in the Zoom App Marketplace build flow.

**1. Put a `.env.example` template in the project root.** The template sorts variables by which API needs them: the Team Chat API (user-level messaging), the Chatbot API (bot-level), or both.

```bash
# Zoom App Credentials (Required for both APIs)
ZOOM_CLIENT_ID=
ZOOM_CLIENT_SECRET=
ZOOM_REDIRECT_URI=http://YOUR_DEV_HOST:4000/auth/callback

# Chatbot Credentials (Required for Chatbot API only)
ZOOM_BOT_JID=
ZOOM_VERIFICATION_TOKEN=
ZOOM_ACCOUNT_ID=

# Server Configuration
PORT=4000
```

**2. Add the app to your account.** Open the Local Test page, click **Add App Now**, then click **Allow** to authorize the app. Zoom then sends you to your OAuth redirect URL, the callback endpoint entered in the app's OAuth information.

**3. Fix a redirect error if one appears.** The guide attributes an OAuth redirect error to a redirect URL that is missing from the allow list. Add the full redirect URL to the OAuth allow lists, which hold the URLs Zoom accepts as valid redirects.

**4. Check the listing.** Click **Preview Your App Listing Page** to see how the app looks in the marketplace.

**5. Share it with teammates.** In the **Authorization URL** section of the Local Test page, click **Generate**, then **Copy**, and send the URL to your colleagues. A security restriction applies: only members of the developer's Zoom account can install a beta app.